A technical writer browsing Anthropic's playground of Claude Code setups and demos notices a legal-looking file in the repository and wants to know what it is and who stands behind it before reading further.

The file is `CLA.md` in the GitHub repository anthropics/claude-code-playground. It holds the Individual Contributor License Agreement, version 2.2, for the claude-code-playground project. The agreement calls that project the "Project" and states that it is owned and managed by Anthropic, PBC, which the text calls the "Company." Whenever later clauses grant rights to "the Company," they mean Anthropic, PBC. CLA is short for Contributor License Agreement. The repository's README adds that the Anthropic DevRel team maintains the repository and is not accepting outside contributions yet.